**Two names for trusting bootstrap delivery in Claude Desktop**

Trusting local commands that a bootstrap server delivers is a true-or-false choice in Claude Desktop's managed configuration, and the setting has carried two names. The newer one, `trustBootstrapDelivery`, dates from v1.26832.0 on 2026-08-06, a release that continued to accept the older spelling. The original one arrived with v1.25927.0 on 2026-08-04, where it was written in JSON under the `bootstrap` object and was called `trustBootstrapLocalExec`.

```json
{ "bootstrap": { "trustBootstrapLocalExec": true } }
```